**My company routes Claude Code through a Claude apps gateway and I don't have a spending cap. Can I still see what I've spent?**

You can, if the versions line up. Claude Code 2.1.319 added spend figures to the `/usage` command for developers who are behind a Claude apps gateway and have no spend limit. It shows three amounts: spend for today, for this week and for this month.

The catch is on the gateway side. The figures appear only when the gateway itself runs version 2.1.319 or later, so if `/usage` shows no spend after you update Claude Code, check which version your gateway is running.